**Code review question. Our JWT middleware downloads the issuer's keys as soon as any token arrives, and our customer lookup runs afterward. Is that order fine for Claude Managed Agents workload authorization grants?**

Swap those two steps. A workload authorization grant (in beta, available by request) is the short-lived JWT that Anthropic sends your OAuth token endpoint to identify an agent and its organization. Its `iss` claim holds a customer issuer, the Anthropic URL that identifies the organization running the agents. Compare `iss` with the customer issuers you stored, and require an exact match. Fetch signing keys only once that match succeeds. When `iss` isn't one you stored, download nothing for it and reject the grant with a standard OAuth error such as `invalid_grant`.